**How to meet the three critical requirements of the scvi-tools skill**

The scvi-tools skill in Anthropic's bio-research plugin (repository anthropics/knowledge-work-plugins) sets out three critical requirements for scvi-tools models: raw integer counts, a selection of 2000-4000 highly variable genes, and batch information passed through `batch_key` for integration. In the steps below, `adata` is the AnnData object that holds the single-cell dataset.

**Step 1. Preserve the raw counts.** scvi-tools models require integer count data. Copy the counts into a layer named `counts` before normalization, and name that layer when registering the data.

```python
adata.layers["counts"] = adata.X.copy()  # Before normalization
scvi.model.SCVI.setup_anndata(adata, layer="counts")
```

**Step 2. Select highly variable genes.** The skill's range for highly variable genes (HVGs) is 2000 to 4000, and its own code takes 2000. The selection call reads the `counts` layer, receives the batch key and uses the `seurat_v3` flavor. A second line subsets the object to the selected genes.

```python
sc.pp.highly_variable_genes(adata, n_top_genes=2000, batch_key="batch", layer="counts", flavor="seurat_v3")
adata = adata[:, adata.var['highly_variable']].copy()
```

**Step 3. Give the batch information.** When the goal is integration, add `batch_key` to the setup call. The skill's example uses the value `"batch"` and still names the counts layer.

```python
scvi.model.SCVI.setup_anndata(adata, layer="counts", batch_key="batch")
```

The calls in steps 1 and 3 are the same method, `scvi.model.SCVI.setup_anndata`, and they differ only in the added `batch_key` argument.